Not every Claude capability waits for the standard API before developers can use it. Experimental features and new model capabilities are reachable earlier by requests that ask for them explicitly. Compaction and preserved thinking works this way: it is in beta on select models, and a Messages API request opts in with the value `compact-2026-09-04`, which a Python SDK call to `client.beta.messages.create` sends as `betas=["compact-2026-09-04"]`. A value of this kind is called a beta header.